**My script's calls to the Claude apps gateway admin API keep failing auth. How do I tell what's wrong, and does the bad key end up in the logs?**

Check the `admin.denied` audit event. It records the client IP, method, path, and a reason, and it omits the key material that was presented. The reason is one of these:

- `invalid_key`: the `x-api-key` header didn't match any configured key.
- `bearer_rejected`: only an `Authorization` header was sent, and it didn't verify as a gateway session in `admin.admin_groups`.
- `no_credentials`: the request had neither an `x-api-key` nor an `Authorization` header.

The Claude apps gateway writes this event to stderr as single-line JSON.